A peer's whiteboard state change in the Zoom Video SDK for Web comes with an `action` of `'Start'` or `'Stop'` and a `userId` number, delivered by `peer-whiteboard-state-change`. For changes in whiteboard status, the handler instead receives a `WhiteboardStatus` value on its own. That event, the other of the two whiteboard events in the Zoom plugin's events reference for Claude, is `whiteboard-status-change`.

```javascript
client.on('peer-whiteboard-state-change', (payload) => { /* handle */ });
client.on('whiteboard-status-change', (status) => { /* handle */ });
```